Rendering a video on Gabriel's server takes a long while, so the client starts a job and asks about it later. His first version treats any later status question as referring to "whichever job this connection started."

The Model Context Protocol (MCP), specification 2026-07-28, requires a different approach. State that has to span more than one request, with long-running tasks and application-level handles as the named examples, MUST be referenced by an explicit identifier, and the client passes that identifier on each request.

The reason is that MCP is stateless. A server processes requests independently and should infer nothing from previous ones, even over the same connection. Gabriel should give every render job its own identifier, have the client include it in each follow-up request, and look the job up by that value instead of by connection.